**Q:** No Agent Skills in my app, only code execution. I've been throwing away the container id after each Messages API call. Am I ever supposed to send it back?

**A:** Two situations call for it. One is continuing a turn that stopped with `pause_turn`. The other is keeping files available from one request to the next, for example when a later message works on a spreadsheet written earlier. In the Anthropic Go SDK, a program without skills returns the id through the `OfString` variant of the `Container` union:

```go
if response.Container.ID != "" {
    params.Container = anthropic.MessageCreateParamsContainerUnion{
        OfString: anthropic.String(response.Container.ID),
    }
}
```

`params` is your `anthropic.MessageNewParams` for `client.Messages.New`, and this is non-beta. If you add skills later, the id moves to `ID` on `OfContainers`.